Claude has conversational strengths that Anthropic's customer support agent guide cites as reasons to pick it over other large language models (LLMs) for support chat. For teams that prioritize natural, nuanced conversation, Claude's language understanding allows context-aware exchanges that feel more human-like. For teams that often receive complex and open-ended queries, Claude handles a wide range of topics without producing scripted responses and without extensive programming of permutations of user utterances.